**Read-only access for connectors on Claude Team and Enterprise**

*Q: I'd love for Claude to summarize our email, but I really don't want it sending anything. Could one of my users just switch sending back on?*

No. Owners on Team and Enterprise plans can limit the actions a connected service may take across the organization, and individual users can't override the limit. You can let Claude search and summarize email while blocking it from sending messages. Likewise, it can read Google Drive files without creating or editing documents, or view Linear issues without creating new ones or changing status.

These restrictions only narrow access. Allowing a write action in Claude never gives anyone more than the source system permits, so the person still needs the underlying permission there to make the change.